**Q: What file format do I get when I pull a Claude Docs document through the Compliance API, and is that a stable feature?**

You can download it as a Word file. The Compliance API gained that ability for Claude Docs documents on October 8, 2026, and it was released in beta, so plan around it as a beta feature. It belongs with the Compliance API's retrieval of files and artifacts. The same date brought a second beta change that may touch the same export job: the chat endpoints began returning chats from the unified Claude experience for Claude Enterprise organizations.